**Q: After a thinking signature error, the older thinking blocks vanished from the requests in my gateway log. Has Claude Code turned thinking off?**

Thinking is still on, and new responses continue to include it. What you're seeing is Claude Code's recovery from a rejected thinking signature, where the upstream provider behind your LLM gateway refuses a thinking block carried over from an earlier turn. One form of that rejection is a `400` whose message says the block is `bound to a different conversation`.

Claude Code responds by removing the earlier thinking blocks from the request and retrying. It then keeps those blocks out of every later request, which explains their absence from your log. Because most of the retry logic matches on error wording, your gateway should pass the upstream's error body through unmodified.